**Showing Claude your approach with files and tools**

An existing template, a strong past piece of work, a set of brand guidelines, or a frequently consulted data file demonstrates how you do a task. When such items exist, they belong in the chat as uploads, and connected tools that Claude ought to use can be named there too. This sharing happens at the start of the conversation in which Claude turns your process into a skill, the reusable format of Claude Skills.